**Q: I figure readers want everything visible at once, so I should start my html-plan tree fully expanded. That's the recommended setting, right?**

No. The html-plan blocks reference says to leave it at the default, which is fully closed. An html-plan page is a tree of claims, and the `open` attribute on the `doc-plan` element sets how far that tree starts open. It takes `open="0…3"` or `open="needs"`. The default, `0`, keeps every claim closed, so the page starts as the list of level-1 claims. The value `needs` opens only the paths that lead to decisions. Both alternatives exist, the higher numbers and `needs`, but the plugin's guidance is to stay with `0`.